Two pages document the Claude Platform Admin API, the API for organization management. The guide, `https://platform.claude.com/docs/en/manage-claude/admin-api.md`, explains authentication and how to use the API from an SDK or the CLI. The reference, `https://platform.claude.com/docs/en/api/admin.md`, gives endpoint parameters, responses and pagination. The guide also addresses member, invite and key management.